**Opus plus Opus and Fable plus Fable advisor pairings**

The Opus main plus Opus advisor pairing in Claude Code has a second Opus review the first. It suits high-stakes tasks where an independent check matters more than cost. The Fable main plus Fable advisor pairing offers the highest capability when Fable is available, and it requires Fable access. In both, the advisor is the second model Claude consults during a task, and it must rank at or above the main model: Opus 5 needs Opus 5 or later, and Fable 5.2 needs Fable 5.2. The advisor tool is deprecated.